# Quoting and input shapes when calling `ant` from a shell

The Anthropic CLI, `ant`, takes structured input from the command line and stdin. Three commands show the forms worth copying exactly.

The first is a message to a Managed Agents session. `ant beta:sessions:events send` accepts YAML on stdin in place of hand-written JSON. A heredoc supplies an `events:` list, where an item of `type: user.message` holds a `content:` list with a text block:

```sh
ant beta:sessions:events send --session-id "$SID" > /dev/null <<'YAML'
events:
  - type: user.message
    content:
      - type: text
        text: Summarize the repo README
YAML
```

The second is the transform for the session's event stream, which should be opened before that message is sent. The GJSON expression contains double quotes, so it sits inside single quotes:

```sh
exec {stream}< <(ant beta:sessions:events stream --session-id "$SID" \
  --transform '{type,text:content.#(type=="text").text,err:error.message}' --format jsonl)
```

Each event comes out as a JSON line holding `type`, `text` and `err`, available on the descriptor stored in `$stream`. A loop that reads such lines needs `ant` 2.14.1 or later and `jq`, and it fits demos and interactive exploration. An application that handles `agent.tool_use` or `agent.custom_tool_use` events, recovers from dropped connections, or deduplicates against `events.list` belongs in the SDK.

The third is shell completion, offered for four shells through `ant '@completion' {zsh|bash|fish|pwsh}`:

```sh
ant '@completion' zsh
```

Leave the quotes around `@completion` in place. Without them, PowerShell interprets the word as a variable and removes it from the command.